**Moving an Owner to custom roles in the right order**

Gareth is an Owner of his law firm's Claude Enterprise organization. He wants a fellow Owner, Mei, to follow the same model and connector rules as her team while keeping her administrative reach, with no gap in between.

Owner access (beta) gives a custom role an Owner's admin permissions, but only for users whose role is "Custom" and who are in a group assigned to that role. Switching Mei from Owner to "Custom" removes her built-in Owner access, so sequence matters:

1. Turn on Owner access on the role's Permissions tab in Organization settings > Roles, and save.
2. Add Mei to a group assigned to that role.
3. Change her role to "Custom."

If the firm's roles come from directory sync with group mappings, Gareth maps Mei's identity provider group to "Custom" rather than Owner.